Fatima's MCP server exposes a folder of product files for a furniture shop. The text files were simple, but the folder also holds photos, and forcing their bytes into a text field produces garbage.

For binary items, the Model Context Protocol (MCP) schema, version 2026-07-28, defines `BlobResourceContents`. It needs two fields: `uri`, the URI of the resource, and `blob`, a base64-encoded string representing the item's binary data. A `mimeType` can be added if it is known, and `_meta` is optional too.

```json
{
  "uri": "file:///example.png",
  "mimeType": "image/png",
  "blob": "<base64>"
}
```

The shape has no `type` field, and the bytes go in `blob`, not `data`. Its counterpart, `TextResourceContents`, has a `text` field that must only be set when the item can actually be represented as text, which rules it out for Fatima's photos.